A cooking assistant app sometimes sees a customer's request declined by a safety classifier. The developer has begun sketching code that spots the refusal, picks a second model and sends the request again, and wonders whether the platform can do this work.

Server-side fallback does it. With this beta feature, the Claude API retries a refused request on another model and returns one response, so the app makes a single call. The developer adds the `fallbacks` parameter to the request and sends the beta header `server-side-fallback-2026-07-01`. The parameter takes either `"default"` or a list of up to three entries.

The beta runs on the Claude API and on Claude Models on Google Cloud (Anthropic managed), for supported models such as `claude-opus-5-6` and `claude-sonnet-5-6`. Only a refusal from a safety classifier triggers the retry; rate limit and overload errors do not.